A site reliability engineer at an online retailer is handed a teammate's laptop. Usage figures from its AI coding tool never reach the team's charts, and he needs to know whether the settings are wrong or the destination is unreachable.

The troubleshooting guide in Anthropic's anthropics/claude-code-monitoring-guide repository covers both checks for missing Claude Code metrics. To see whether the OTLP endpoint, the address of the metrics collector, is accessible, it runs:

```bash
curl -v http://localhost:4317
```

To verify the required environment variables, it prints each one:

```bash
echo $CLAUDE_CODE_ENABLE_TELEMETRY  # Should be 1
echo $OTEL_METRICS_EXPORTER          # Should be otlp
echo $OTEL_EXPORTER_OTLP_ENDPOINT    # Should be your collector endpoint
```

He compares the output with the expected values: `CLAUDE_CODE_ENABLE_TELEMETRY` is 1, `OTEL_METRICS_EXPORTER` is `otlp`, and `OTEL_EXPORTER_OTLP_ENDPOINT` is the collector endpoint.